An alerting rule at a solar installation company pages the IT manager with "uncapped Claude spending" whenever a stored cap record comes back without a number. The rule looks records up one by one through `GET /v1/organizations/spend_limits/{id}`, part of the Spend Limits API for Claude Enterprise. That endpoint returns a configured spend-limit row, and on such a row a `null` `amount` says only that no numeric spend limit is set. It does not establish that anyone is unlimited, so the alert claims more than it knows. The rule should read the member's effective row from `GET /v1/organizations/spend_limits/effective` instead. On that row, `null` means unlimited and `"0"` means the member cannot use Claude beyond their plan's included usage. Both `GET` calls need an Enterprise Admin API key with the `read:spend_limits` scope.